One shared list of event-name constants is risky for a service that both streams Claude Managed Agents sessions (beta) and receives webhooks about them. The two channels have separate sets of event types, and the names do not always match. The idle case shows the difference: the stream handler compares against `session.status_idle`, and the webhook handler needs `session.status_idled`.